A founder building on Claude Managed Agents may name a service whose key or token they cannot produce on the spot. The first version (v0) then proceeds with a stand-in: pasted samples, content from the public web, or a mocked connector. A mock follows the outbox or custom-tool pattern and draws its endpoint schemas from `mock-connectors.md`, which prepares the agent's behaviour for the real thing before any credential exists. Later, a vault-backed version replaces the stand-in. Anthropic's launch-your-agent skill calls this rule the "credential test".